**Files showed up under `/mnt/memory/` in my self-hosted Claude Managed Agents sandbox, then disappeared after the session. Did I lose the agent's memory?**

What you saw is normal behavior. The memory store itself, including its version history, is hosted by Anthropic, even when you self-host sandboxes in Managed Agents (beta).

The files under `/mnt/memory/` are a working copy. When a session attaches a memory store, your worker keeps that copy in the sandbox while it serves the session and syncs changes back to the store. Once it finishes with the session, the worker deletes the copy.

Two exceptions are worth knowing. A worker that exits without running its teardown leaves the copy in place for you to clean up, and nothing is uploaded from a store attached with `read_only` access.